**Code Review: A Continuation Helper for the Claude Messages API**

A pull request adds this Python helper, built on the `anthropic` SDK, to extend responses that stop at `max_tokens`:

```python
def continue_response(client, model, prompt, message):
    return client.messages.create(
        model=model,
        max_tokens=4096,
        messages=[
            {"role": "user", "content": prompt},
            {"role": "assistant", "content": message.content[0].text},
        ],
    )
```

**Message structure.** The shape matches the prefill pattern from the May 8, 2024 Claude Cookbook notebook: the original user prompt goes out unchanged, and the truncated output, `message.content[0].text`, follows as the closing assistant message. Callers must pass the same `prompt` used in the first call.

**The `model` argument.** Accepting any model is the main defect. This pattern works only with `"claude-haiku-4-5"`, the legacy Claude Haiku 4.5. Passing Claude Opus 5.5, Claude Sonnet 5.5, Claude Fable 5.1 or Claude Haiku 5.5 produces a 400. Either hard-code the legacy model or add a path for current models.

**Suggested path for current models.** Replace the prefill with a new user turn, such as `{"role": "user", "content": "Continue exactly where you left off."}`, placed last in `messages`.

**Billing comment.** A teammate asked whether the first response gets billed as output again. It does not. On Claude Haiku 4.5, the prefilled text (4096 tokens in the notebook's example) is read as input in the second call and charged once at that point as input tokens. Those tokens are not double-charged as output. A short docstring noting this would help callers estimate spend.